**Do I need to opt in to multiple tool calls per response? And can I turn it off in both the Messages API and Managed Agents?**

No opt-in is needed. In the Claude Messages API, parallel tool use is on by default, and you disable it by setting `disable_parallel_tool_use: true` inside the `tool_choice` object. It isn't a top-level request parameter. In the Python SDK, pass this argument to `client.messages.create`:

```python
tool_choice={"type": "auto", "disable_parallel_tool_use": True},
```

With the `auto` type, that setting means Claude calls at most one tool per response and may still answer in plain text.

Managed Agents works differently: parallel tool use is always on there. Its status in Managed Agents is beta, on the Claude API, Claude Platform on AWS, and Claude Models on Google Cloud (Anthropic managed).